`loadConfig()` called with no argument in `@anthropic-ai/sdk` v1, the Claude API TypeScript SDK, uses the same credential order as the client. In that order the workload identity federation variables precede the active profile on disk, reversing v0. It also shares the client's handling of a bad `ANTHROPIC_PROFILE`: a name with no matching profile throws an `AnthropicError`. On a client, the error comes from the first request. Version 0 skipped the missing profile.